**Q: MCP server needs the user's API key. Example?**

Send an `elicitation/create` request, which asks the user for information through the client, and use URL mode. MCP specification 2026-07-28 illustrates sensitive data collection with these parameters:

```json
{
  "mode": "url",
  "url": "https://mcp.example.com/ui/set_api_key",
  "message": "Please provide your API key to continue."
}
```

Here `url` is where the user should navigate, and `message` tells them why they are being asked. All three fields, `mode` included, are required. There is no `requestedSchema` in this shape, since that field belongs to form mode, which is intended for non-sensitive information.